`client.beta().environments().work()` in the Anthropic Rust SDK includes beta methods for reading and updating self-hosted work. `retrieve` and `update` share one path, differing in HTTP method, and both return `BetaSelfHostedWork` when awaited. `list` returns `Page<BetaSelfHostedWork>`, a page of work items in an environment, and `stats` returns `BetaSelfHostedWorkQueueStats`.

```text
retrieve(WorkRetrieveParams)  GET  /v1/environments/{environment_id}/work/{work_id}
update(WorkUpdateParams)      POST /v1/environments/{environment_id}/work/{work_id}
list(WorkListParams)          GET  /v1/environments/{environment_id}/work
stats(WorkStatsParams)        GET  /v1/environments/{environment_id}/work/stats
```